**Q: I inherited a Claude Enterprise MCP tunnel from a colleague who left. Am I now expected to upload a CA and reissue certificates by hand?**

That depends on who issues the tunnel's server certificate, so find that out first.

If the tunnel uses your own certificates, three manual tasks apply: adding your certificate authority (CA) to the tunnel, checking each server certificate before you deploy it, and renewing the certificate yourself. No job renews a certificate that you issued, and requests fail when it expires.

If the setup component issues the server certificate, those manual tasks aren't the ones to follow. Check that renewal runs instead.